**Q: Some citations in my regulatory-legal drafts have `[verify]` next to them and some name where they came from. What's the difference?**

The plugin, from Anthropic's claude-for-legal repository, tiers its citations by origin. When a citation is retrieved through a connected research tool, it is tagged with where it came from and can be traced back. When it comes from the model's knowledge or from web search, it carries `[verify]` or `[verify-pinpoint]`. Those tagged cites should be checked against a primary source before anyone relies on them. The README's stated reason for the tiers is to direct your verification time to where it matters.